`error.details.workspace_id` names the workspace that an Admin API create request made before it returned `workspace_created_incomplete`. In Enterprise Frontier Safeguards (beta), the response's message usually tells you to update that workspace, and following the message is the way forward. Organizations with Legacy Zero Data Retention (ZDR) are the exception. When such an organization gets a message that says to update the workspace, it archives that workspace and creates a new one instead.